**Morning triage: working out what an overnight round did**

You left `/claude-api hillclimb` iterating on your Claude-powered app and came back to a round directory, `vN/` (for example `v5/`). Its files appear at different stages, so they show how far the round got.

1. **`change.*`** is written before the eval runner launches. It belongs to the quick work that the main session does when it applies the round's change.
2. **`progress.txt`** is updated during the run with a copy of the runner's progress line.
3. **`results.jsonl`** and **`summary.json`** are the two files that get checked once the runner has exited.

Three situations call for three responses.

**Full rows and a summary.** With N cases and R repetitions, `results.jsonl` holds N×R rows and `summary.json` exists. This is what confirms a finished round. A completion notification from the background `Bash` call is weaker evidence, because it reports the runner's exit and says nothing about completeness.

**Too few rows.** Suppose 30 cases at 2 repetitions produced 52 rows instead of 60. Launch the identical runner command again. Resume is idempotent at (case, rep), so the run continues from where it stopped. The same remedy applies when the runner was cut off at its time limit.

**Exit code 2.** The eval scaffold's harness-integrity gate blocked the run: the hash of the harness files differs from the one last recorded with `--approve-harness`. Relaunching does not clear this, because the block lasts until you have looked at the diff and approved it. The agent was right to leave it for you, since `--approve-harness` is the user's to run and is never passed from an unattended round.